An account brief built in Claude Cowork can draw straight from a seller's own systems, and Claude is more powerful when it works with them directly. The way to enable this is to add a connector per tool: one for Salesforce, one for Google Drive, and so on for each tool Claude should reach. Permissions and access remain under the user's control.